**Q: Two things about claims in html-plan: how do I get branches at the end with no number on them, and can I link from one part of the plan to a claim elsewhere?**

Both are attributes on `doc-claim`, the element that holds one claim in an html-plan tree. Claims are normally numbered, but `aux="shared"` and `aux="scope"` mark the two unnumbered last branches.

For links, give the target claim an `id` and point to it with an ordinary anchor of the form `<a href="#id">`. The target does not have to be open already. When a link leads into a closed claim, the page opens the way to it, so links still work on a plan that starts with every claim closed.